Taking a pull request from retrieval to a decision can be written as a four-step Claude Code slash command. Given a PR number as `$1` (declared with `argument-hint: [pr-number]`), it first fetches the pull request through inline bash:

```markdown
1. Fetch PR: !`gh pr view $1`
```

Claude then reviews the changes, runs checks, and ends by approving or requesting changes. The frontmatter grants `allowed-tools: Bash(gh:*), Read`. This pull-request command is the "Workflow Pattern" of the command-development skill in the plugin-dev plugin.